**Scope of the `cma-sandboxes` network policies**

The `cma-sandboxes` network policies control where Claude Managed Agents (beta) sandbox pods on your Kubernetes cluster can connect. Their coverage stops short of the ports that the cluster's own nodes listen on. This holds on every cluster, and choosing `fqdnGke` over the default value of `egress.mode` doesn't change it. As the cluster's operator, you handle node isolation, and the chart's install guide on GitHub covers it under "Node isolation you own".